A cleanup script that archives the same federation issuer twice on the Claude API gets the issuer back the second time, and `archived_at` still shows the time of the first archive. Repeating the request does not move that timestamp. This is the idempotent behavior of Archive Federation Issuer, the beta endpoint `POST /v1/organizations/federation_issuers/{federation_issuer_id}/archive`, which archives an external OIDC identity provider that the organization registered for workload identity federation.